**Q: My understanding is that Numbers Game doesn't keep its own copy of our clients' Ramp records when we use the NumbersGame Ramp plugin in Claude. Is that accurate?**

Yes, according to the NumbersGame Ramp listing on the Claude marketplace. It states that Numbers Game does not store Ramp records. The records are read when you ask and then passed to Claude. The listing also names three kinds of employee information that are never passed on: email addresses, phone numbers and bank details. So if an accountant asks Claude to search a client's reimbursements, the records are read from Ramp at that moment and handed to Claude, without those employee contact and banking details.